**Should my parser reject values it doesn't recognize?**

*I like strict schemas. For Compliance API session data I planned an enum for `product_surface` and a hard failure on unknown fields. Any downside?*

Yes: that design can break when Anthropic ships a new product surface. `product_surface` identifies which product a session came from, with values such as `cowork` or `claude_code`, and the set can grow. Handlers for the session endpoints, which serve Claude Enterprise organizations, should be forward-compatible in two ways. Pass along any `product_surface` value you don't recognize, and ignore fields you didn't expect. Remember that on local sessions the value can be `null`.

```python
def to_record(session: dict) -> dict:
    # Read only the needed fields; extra fields are ignored.
    return {
        "id": session["id"],
        # Unknown values and None are kept as is.
        "product_surface": session.get("product_surface"),
    }
```